A dedicated JSON schema is a detailed schema written for one specific extraction task, as opposed to the flexible `to_json` tool that accepts any object and takes its structure from the prompt. With Claude on Amazon Bedrock, dedicated schemas remain the right choice in three cases: critical production data extraction tasks, complex nested data structures, and work that needs the highest possible accuracy. The flexible tool's results are not quite as good, though it needs much less setup.